Months ago, someone at a pet-adoption charity hand-edited the container definitions for its applicant-matching agent so that extra credentials would reach the server. A volunteer is now writing the checklist for the next release and asks whether those edits survive.

They don't. Upgrading self-hosted Claude Managed Agents replaces `docker-compose.yml`, and two kinds of edit live in that file: variable names added to the `environment:` list of the `cma-server` service, and lines added to the `x-server-mounts` list, such as:

```yaml
- ./gcp-key.json:/etc/cma-server/gcp-key.json:ro
```

The checklist should say to record both kinds from the old file and repeat them in the new release's `docker-compose.yml` before starting its stack. The server container receives only the variables named in the `environment:` list, so a value in `.env` whose name was left off doesn't reach the upgraded server.